**Q: Experienced with LlamaIndex, new to this pattern. In the Claude Cookbook multi-document setup, do I have to write my own routing logic to choose between document agents?**

The recipe writes no routing function. "Multi-document agents" (published March 2, 2024) defines its top-level retriever as another `VectorStoreIndex`, built over `objects`, a Python list of `IndexNode` items that each hold a short description and a link to one document's agent:

```python
from llama_index.core import VectorStoreIndex

vector_index = VectorStoreIndex(
    objects=objects,
)
query_engine = vector_index.as_query_engine(similarity_top_k=1, verbose=True)
```

This index is constructed with `objects=objects`, unlike the per-document indexes, which use `VectorStoreIndex.from_documents(...)`. The query engine is created with `similarity_top_k=1` and `verbose=True`. In the recipe's sample run, a question about Toronto's population enters the Toronto agent.